Kenji maintains his university's internal catalog of software integrations. The communications office wants a media monitoring add-on for Claude, and his catalog entry has a field for how many tools the add-on exposes and how they are grouped.

The add-on is the Meltwater MCP server, which connects AI tools and workflows to Meltwater's media and social intelligence. Its Claude marketplace listing shows ten tools, and their names fall into three groups by prefix. One tool stands alone: `explore_plus_list_searches`. Six begin with `listening_`, such as `listening_create_search` and `listening_list_filter_sets`. The remaining three begin with `unified_retrieval_`, such as `unified_retrieval_query_gen_tool`.

Kenji records the count as one plus six plus three, for a total of ten. In the requirements field he adds that the Meltwater server needs an active Meltwater subscription.